# Troubleshooting: Upgrading Anthropic.Aws (C#) Through the October 2026 Releases

The Anthropic.Aws package of the Anthropic C# SDK shipped three versions within eight days of October 2026: 0.6.0, 0.7.0 and 1.0.0. Each symptom below traces back to one of them.

**Symptom: a `UserProfiles.ActionUrls` request throws `NotSupportedException`.**

*Cause.* The AWS gateway doesn't support these requests. Version 0.7.0 (2026-10-20) changed `AnthropicAwsClient` so that it throws `NotSupportedException` when one is attempted.

*What to do.* Read the exception as deliberate SDK behavior. Remove the `UserProfiles.ActionUrls` call from code paths that use `AnthropicAwsClient`.

**Symptom: no spans from the SDK appear in the application's traces.**

*Cause.* Native OpenTelemetry tracing was added to the client in version 0.6.0 (2026-10-14), so an older package lacks it. On 0.6.0 or later, the tracer provider (the OpenTelemetry object that selects which sources of spans get collected) may not include the SDK's source.

*What to do.* Check the installed version first. Then register the source named `com.anthropic.sdk.csharp*` with the tracer provider, keeping the asterisk at the end.

**Symptom: a dependency update tool proposes a major-version jump to 1.0.0.**

*Cause.* Version 1.0.0, dated 2026-10-21, added support for the new API version 2026-10-21. That addition was listed both as a feature and as a breaking change.

*What to do.* Handle the move to 1.0.0 as a breaking upgrade and test the application against it before merging. The release date and the API version happen to be the same string, 2026-10-21, so state which one is meant when recording the change for teammates.